**From gene expression data to testable hypotheses**

A biologist who has gene expression data and wants testable hypotheses about the underlying mechanisms faces two heavy jobs: the bioinformatics computation and the reading and synthesis of published literature. Both can be handed to Claude. In this arrangement the scientist keeps supplying knowledge of the field and concentrates on the creative side of discovery, while Claude looks for patterns in the expression data and helps shape them into hypotheses. This use case is genomic data analysis with Claude as a research partner.